Mei has a file of coding tasks and keeps copying each one by hand beneath the same instruction before sending it to Claude. She wants Python to do the merging so every task gets identical wording around it.

That job belongs to `run_prompt`, the simplest of three functions in the evaluation pipeline from the Claude Academy course "Building with the Claude API". It takes a test case (one entry from the dataset, with a `task` field), inserts it into the prompt template, and returns Claude's output:

```python
def run_prompt(test_case):
    prompt = f"""
Please solve the following task:

{test_case["task"]}
"""
    messages = []
    add_user_message(messages, prompt)
    output = chat(messages)
    return output
```

`add_user_message` and `chat` are the course's helper functions, so Mei needs them defined in her code. The template here contains no formatting instructions, so Claude will likely return more verbose output than she needs until she refines it.